**Q: For reloading `$.state` in a Claude Code mod, why filter `classic.SessionStart` by `source`? And should `/branch` be `'branch'`?**

The event fires in more cases than the three commands that reset `$.state`. It also fires at startup and after compaction, and compaction leaves `$.state` intact. Filtering on `source` restricts the hook to `/clear`, `/resume` and `/branch`. The last one reports its source as `fork`, so use that string:

```javascript
on('classic.SessionStart', { source: ['clear', 'resume', 'fork'] }, async ($, e, next) => {
  await loadCount($)
  return next(e)
})
```

In this hook, `loadCount` is a helper of your own that copies the saved value from `$.store`, the mod's key-value store, into `$.state`.